Three developers on one team each want to split off work from a Claude Code conversation, and they keep picking the wrong command. Ana wants a copy to run on its own while she stays put. Ben wants a side job done with the answer delivered into his current chat. Chidi wants to step into a copy himself and explore a different direction.

Each need has its own Claude Code command:

- Ana uses `/fork [prompt]`, which copies the conversation into a new background session and leaves her working in the original.
- Ben uses `/subtask`, which hands a side task to a subagent whose result comes back into this conversation.
- Chidi uses `/branch`, which switches him into a copy.

Ana's case has one exception: when agent view is turned off, `/fork` starts a forked subagent instead.